**One huge project is missing after the move to the desktop app**

A policy writer brought her old browser chats and projects into Claude Desktop. Nearly everything arrived, but her largest project is absent, and a new chat starts with "Not imported:".

This is how the import from Claude for Government Web handles oversized items on Claude Desktop 4.29.0 or later. Release 2026.11.10.1 of Claude for Government changed it so that a chat or project too large to import is left out instead of failing the whole import. The "Not imported:" chat tells the member to contact their administrator, which is her next step.

Her administrator can see the number of items skipped for size in the Compliance API. The `user.web_data_export_completed` activity counts them in the field `left_out_conversations_and_projects_too_large`.